An IT director manages all app access through Okta groups and wants Claude's connectors to follow the same groups. A friend at a small shop with no identity provider asks whether that rules her company out.

Enterprise-managed auth, on Claude's Team and Enterprise plans, has a route for each. IdP-managed auth, which is generally available, requires single sign-on (SSO) with a supported identity provider (IdP), enabled on Claude and on the connector. The identity provider then controls who gets access. Okta is supported, with more identity providers coming soon, so the director chooses "IdP-managed" as the Identity source in a connector's Managed authorization setup.

The friend's option is Claude-issued auth, which is in beta. It uses no identity provider and needs no identity provider setup. Claude signs in current members of the organization instead, and only with connectors whose provider supports Claude-issued auth.